Pagespool's Sankey Diagram Maker plugin starts from numbers that the user hands to Claude. The plugin's listing names three examples of such numbers: those of a budget, those of a job search, and those of a person's energy use. What the user gets back is a Sankey diagram, with bands as wide as their amounts, which can be printed or placed in a presentation.